The experimental advisor in Claude Code is a feature that brings in a second model's input on a task. Anthropic covered its future in a Claude changelog entry dated December 21, 2026 and labeled "Deprecated". That entry announced that the advisor would turn off starting January 5, 2027 whenever Claude Code is used through Anthropic's own API and apps. One exception was named: Claude Enterprise in AWS Marketplace.